**Computer toolset config objects**

`ComputerHoldKeyConfig`, `ComputerKeyConfig`, `ComputerLeftClickConfig` and `ComputerLeftClickDragConfig` are objects defined in the Claude Messages API for its computer toolset. Each holds the config overrides for a single action. In order, they apply to `hold_key`, `key`, `left_click` and `left_click_drag`. They are among the toolset's per-action config override objects, which also include `ComputerDoubleClickConfig` for `double_click`.

```
ComputerHoldKeyConfig        hold_key
ComputerKeyConfig            key
ComputerLeftClickConfig      left_click
ComputerLeftClickDragConfig  left_click_drag
```